A crossword-construction tool rewrites the grid inside an old message after each fill. Its developer believes that only Claude Fable 5.1 objects to such edits, and plans to move to Claude Opus 5.5 or Claude Sonnet 5.5 to avoid the matter.

Both models run the same prefix check on the Claude API. The check compares the conversation before a replayed `thinking` block with what the block's `signature` recorded. It was observed on Claude Opus 5.5 on 2026-09-23 and on Claude Sonnet 5.5 on 2026-09-29, and the outcome for an edited history depended on `prefix_mismatch_behavior`:

- `"error"`: a 400.
- `"drop_block"`: a `prefix_binding_mismatch` drop.
- Unset: a `thinking_mismatch_allowed` entry.

Changing models therefore does not excuse the grid rewrite. One limit applies to Claude Sonnet 5.5: its `"between_tools"` thinking type has no `drop_block`, so there the tool must only append, or strip thinking blocks from the edited turn on.